**Side by side: a manual marketplace and a newly connected repository**

A plugin marketplace in a Claude Enterprise organization holds plugins, and the Plugins API describes it with a `plugin_marketplace` object. Consider two organization-owned examples: one with `source` set to `manual`, and one with `source` set to `gitlab` whose repository was just connected and has had no synchronization attempt. The other possible sources are `github` and `public_git`.

| Field | Manual | Newly connected GitLab |
| --- | --- | --- |
| `owner` | `{"type": "organization"}` | `{"type": "organization"}` |
| `sync_status` | `null`, permanently | `null` until the first attempt |
| `last_sync_ended_at` | `null` | The marketplace's creation time |

The two share several traits. Both were created in claude.ai, which is also where a repository is connected and where a marketplace is deleted; the API reads them and can set an organization marketplace's default installation setting. Each keeps its `name` for life, and `owner` is structured as it is on a plugin. Lookups fail the same way: omitting the `marketplace_` prefix from the ID gives `400`, and a prefixed ID that is unknown or owned by another organization gives `404`.

They diverge once synchronization starts. The GitLab marketplace's `sync_status` then reports the latest outcome as `in_progress`, `success`, `failed_content`, `failed_transient`, `failed_auth` or `failed_limits`. Its `last_sync_ended_at` becomes the finish time of the most recent attempt, whether that attempt worked or failed. The manual marketplace is never synchronized, so both fields remain `null`.